It is tempting to nudge Claude with a user message saying "Continue." when a server-side tool turn comes back unfinished, but the Claude API should not be sent one. A response with `stop_reason: "pause_turn"`, returned when the server's sampling loop for tools like code execution reaches its iteration limit, is resumed by appending it unchanged as an assistant message and making another request. The conversation then ends on the assistant's paused content, and the API knows to resume because it detects the trailing `server_tool_use` block there.